**Q: Someone told me MCP tunnels only work with federation if you deploy through Helm. True?**

That's mistaken. Skipping programmatic access (the Workload Identity Federation option) is fully supported, and the Helm and Docker Compose deploy guides each have a **Without programmatic access** tab. In this manual flow you create the tunnel in the Claude Console and then do three things yourself:

1. Get the tunnel token.
2. Generate a CA certificate and register it on the tunnel.
3. Supply the token and your server certificate to the tunnel stack as secrets.

Programmatic access is the recommended path because the stack fetches the token and generates and registers the CA automatically, but it is optional. MCP tunnels on Claude Platform are in research preview and require an access request.